An `anthropic-version` header with a bad value is rejected throughout Anthropic's Compliance API. Two kinds of value count as bad: an empty one, and one that is not an available API version. In both cases the response is a 400 `invalid_request_error`, and this holds for every endpoint under `/v1/compliance/*`. A value such as `2026-10-21` is an available version.